**Q: What did Anthropic's security team automate early on with Claude?**

One of its first security automations was a simple web application for the PSR, or project security review, powered by Claude Opus. Anthropic Deputy CISO Jason Clinton described it in his July 21, 2026 article on securing the company's software development lifecycle. The application ingested a project design document and analyzed it against the MITRE ATT&CK framework. From that analysis it identified potential vulnerabilities and suggested mitigations. It belongs to the Plan stage of the lifecycle, and Anthropic later enhanced it significantly by connecting it to an internal knowledge index.